Passing `--scope` to `claude plugin enable` or `claude plugin disable` in Claude Code can target a scope (a settings file: `user`, `project`, or `local`) where the plugin isn't declared. If that scope takes precedence over the one that declares the plugin, Claude Code writes an override at the scope you passed. This command turns off a project-enabled plugin for you alone:

```bash
claude plugin disable formatter --scope local
```

With any other undeclared scope, no override is written and the command fails.